**How to Find a Hotel with the Wyndham Plugin for Claude**

These steps describe how a traveler moves from an idea to a booking with Wyndham Hotels and Resorts, a plugin listed in the Claude marketplace on claude.com under the tagline "Book thousands of hotels."

1. **Say what you want in ordinary words.** The plugin lets you search by destination, budget, travel dates, local attractions and more. Several criteria can share one request. One prompt suggested in the listing combines an attraction, a pet requirement and a price ceiling: "Find a pet-friendly hotel near Great Smoky Mountains National Park under $175 per night."

2. **Review the recommendations.** The listing says travelers get personalized recommendations tailored to their needs.

3. **Compare amenities and prices.** The comparison spans Wyndham Hotels & Resorts' portfolio, from affordable hotels and airport stays to beach resorts, extended-stay options, pet-friendly rooms and business accommodations. A family could use the listing's sample prompt "Compare family-friendly hotels in Orlando with free breakfast and a pool." Someone flying out of Los Angeles could try another: "Show me airport hotels near LAX for an early morning flight."

4. **Continue to Wyndham to book.** Planning, discovering destinations and comparing hotels all happen within Claude through natural conversation. When you have settled on a hotel, you continue to Wyndham Hotels & Resorts and book there directly.